A real estate agent wrote long, careful instructions for listing write-ups but gave them only a vague one-line summary. She asks what Claude goes by when deciding whether to open those instructions.

According to the skill-creator skill in Anthropic's claude-plugins-official GitHub repository, skills appear in Claude's `available_skills` list with their name and description, and Claude decides whether to consult a skill based on that description. Skill-creator says this of Claude generally and names no model version. The description is the field in the frontmatter at the top of the skill's SKILL.md file, so the agent's one-line summary is what carries the decision. Skill-creator explains this mechanism because understanding it helps in designing better eval queries, the sample prompts used to test whether a description triggers the skill when it should.